The operations lead of a small veterinary practice is also the admin of its single Slack workspace. Claude has stopped answering everywhere there, and a colleague has told her the app needs to be put back on top of itself. She wants the exact clicks.

Reinstalling the Claude app, which powers Claude Tag in Slack, is a job for a Slack workspace admin and takes these steps:

1. Open Claude for Slack at https://claude.com/claude-for-slack.
2. Select **Add to Slack**.
3. Approve the consent screen that Slack presents.

One detour is possible at the last step: Slack may display **Unapproved permissions requested** rather than completing the install. In that case the reinstall hasn't finished, and that message has to be dealt with as its own problem. She should run these steps with the existing app still installed, because removing it first deletes the workspace's Claude data.